Some sub-agents need no tools to do their work. The translator in Anthropic's Agent SDK workshop (anthropics/agent-sdk-workshop) is one: its system prompt says that it receives text and a target language and produces a translation, so the prompt is enough. In the workshop's Python library, such a prompt-only specialist is configured by passing an empty list to the field of its `AgentDefinition` that lists usable tools:

```python
tools=[]
```